Rafael's fintech team has been launching Claude Code runners by hand on spare VMs and wants them on the cluster instead.

Claude Code self-hosted environments, in public beta on Team and Enterprise plans, have a Kubernetes recipe for this: a Deployment called `claude-runner` in the `claude-runners` namespace, with 3 replicas and `terminationGracePeriodSeconds: 90`. The Secret `claude-runner-environment-secret` is mounted read-only at `/etc/claude`, and the container takes these args:

```yaml
args:
  - self-hosted-runner
  - --environment-secret-file
  - /etc/claude/environment-secret
  - --capacity
  - "4"
  - --base-dir
  - /workspace
```

One gap needs filling before he relies on it. The manifest has no CPU or memory `resources` on the runner container, so Rafael should add a block sized for the capacity he runs. At `--capacity 4`, up to four sessions share the container's CPU and memory.